**Questions and answers about onboarding with Wonda**

**Who offers Wonda?**
Wonda is the Claude-powered AI coach of Wondr Health, a North American digital health startup. Employees get Wondr's behavior-based weight management program through an employer-sponsored benefits plan, and the program brings together human coaches, accountability tools and a structured curriculum.

**What happens in the onboarding conversation?**
Wonda collects the participant's "My Why" and guides goal setting. It answers questions from Wondr's actual curriculum by way of a retrieval augmented generation (RAG) pipeline, and it begins building the trust that leads the participant on to a human coach. The team at Blank Metal, the engineering firm that built Wonda with Wondr, says, "It's not a generic chatbot, but a purpose-built coaching presence."

**How long does it take?**
The guided conversation lasts 10 minutes. Anthropic's case study of Wondr Health compares this with the 30 to 60 minutes that onboarding historically took a human coach.

**Does a shorter onboarding mean a shorter coaching relationship?**
It does not, according to the case study, which says the time was cut without shortening the relationship that onboarding leads into.

**How was Wonda tested?**
No real participant met the coach until Wondr's team had run 700+ questions through it. Clinical and coaching staff worked in a testing console built in Next.js and hosted on Vercel, and they did not need engineering support to use it. They tested Wonda's responses across six user personas, each of which carried realistic simulated metadata.